When a user asks Claude for an export from your product, your connector's tool points to the file, and Anthropic's servers fetch it from that location. The result needs a description of the file in `content`, repeated in `structuredContent` whenever that field is present. It also needs a download target for each file being returned. Those targets go in the result's `_meta`, under the key `io.modelcontextprotocol/files`, in an array named `downloads`. This mechanism is part of the MCP File Uploads and Downloads extension, which is experimental.